The prompt generator is a tool in Anthropic's Developer Console, available since May 10, 2024. It helps developers guide Claude to generate high-quality prompts that are tailored to their specific tasks. Claude does the generating, while the developer steers it toward the task that the prompt is meant to serve.